**What survives: reinstalling versus uninstalling self-hosted Managed Agents on Kubernetes**

Self-hosted Claude Managed Agents runs on a cluster as two Helm charts: a server in the namespace `cma-server`, and a dispatcher with per-session sandbox pods in `cma`. Two operations remove parts of that setup, with very different reach.

A *reinstall* of the sandbox chart is a repair. It applies when GKE dropped the Agent Sandbox `v1alpha1` API before an environment switched to `v1beta1`, which makes `helm upgrade` fail with `no matches for kind "SandboxTemplate"`. It may begin only once the cluster no longer lists `v1alpha1` and the requirements of the `v1beta1` move are met. Helm's history is lost. Sandboxes, volumes, and network policies remain, although sessions get no sandbox until the work finishes.

An *uninstall* is a removal. Both namespaces go, with their Secrets, the sessions' `/workspace` volumes, and any database inside them. Age protects no session's files, so needed files are copied beforehand. A database outside the two namespaces is left alone, and under a storage class whose reclaim policy is `Retain`, the underlying disks persist until someone deletes them.

The command `helm uninstall` needs care in both cases. After a failed reinstall it must not be run, since it removes the sandboxes' network policies. The right response is to fix the cause and repeat the reinstall commands, with `--force-conflicts` on `helm install` if `.spec.replicas` is the only conflict. During a real uninstall it comes after the sandboxes are deleted, because it doesn't stop the sandboxes that the dispatcher created for sessions, and those lose network access. Automated sync from a tool such as Argo CD is also switched off for good when uninstalling.